voiceflow-evaluations is the testing skill in the Voiceflow plugin for Claude, which is listed in the plugin marketplace on claude.com. It is for creating or running Voiceflow saved tests and evaluations, defining quality criteria, and interpreting test results. The description attaches a limit to that last task: results are to be interpreted "without overstating coverage." It is one of six skills that the plugin lists.